Searching a CRM only by each person's contact record can miss open tasks entirely, since household-linked tasks do not appear in contact-only lookups. The cause is that many CRMs store the household as a separate record carrying its own id, and Wealthbox stores it as a contact. Anthropic's Claude for Financial Advisors plugin accounts for this in `/pre-meeting`, which tells Claude to collect tasks from the household record and also from every person contact, a practice it calls pulling "at both grains".